Deciding which evaluation cases to resend after a bulk run means finding out how each one ended. In a Message Batch on Claude Platform, one case going wrong has no effect on the others, so outcomes can be mixed. Keep an eye on processing status while the batch runs, then read every request's `result` field. It says `errored` (with extra details about the error), `expired`, `canceled` or `succeeded`, which tells retry logic where to act.